A client that resumes paging through a local session's messages more than 24 hours after it began, using a saved `page` token, gets an explicit 400 from the Claude Compliance API. The fix is to start over from the first page, which reads the transcript under the retention boundary that applies now. The cause is boundary pinning: the "Retrieve local session messages" endpoint locks in the organization's retention cutoff on the walk's first page and honors it for only 24 hours.

```
GET /v1/compliance/apps/sessions/local/{local_session_id}/messages
```